Before writing Ruby code that calls `client.files` with no beta header, check which release of the Anthropic Ruby SDK the project has installed. Header-free access to the Claude Files API, the part of Claude Platform that handles uploading and downloading files, depends on the SDK being recent enough. The requirement is SDK 1.64.0 or later.